**My Zoom app needs to post, edit and tidy up team chat messages for the current user, maybe with files and reminders too. Is there one scope for all that?**

Yes, the classic OAuth scope `chat_message:write`, described as "View and manage current user's team chat messages". The Zoom plugin's `classic-scopes.md` reference associates these operations with it:

- Messages: send, update, delete, react to a message, and mark a message read or unread.
- Files: send a chat file and upload a chat file.
- Reminders: create a reminder message and delete a reminder for a message.
- Bookmarks: add or remove a bookmark and list bookmarks.
- Scheduled messages: list them and delete one.
- Reading: get a message, get a forwarded message, and list user's chat messages.